A QA tester wants to know whether a program launched from an allowed shell inherits the shell's network access. His one-line test is denied, so he is ready to report that it does not.

The openshell-policy project in Anthropic's claude-quickstarts repository once made the same error. An earlier version of its ISSUES.md said that NVIDIA OpenShell's extension of binary rules to child processes was resolved in 0.1.2. The mistake was in the test:

```
bash -c 'curl …'
```

Given a lone command, bash execs it rather than forking, so the curl that ran had no bash ancestor and was denied. In this form curl is a child of bash, and it was allowed on 0.1.2 under a bash-only rule:

```
bash -c 'curl …; true'
```

The tester should rerun with that form, since the behavior still held on 0.1.2.